After asking Claude Code for a one-line fix in a Windows-1252 subtitle file, a translator notices that accented letters throughout the file have turned into the same placeholder symbol. Her installation turns out to be v2.1.290.

The version explains it. Before Claude Code v2.1.296, the Edit and NotebookEdit tools applied edits to files that weren't valid UTF-8 and saved every byte they couldn't decode as the replacement character `U+FFFD`. The Write tool had a separate cutoff: before v2.1.299, it could replace such a file and save it as UTF-8.

On those versions, the fix is to update Claude Code. From v2.1.299 on, all three tools refuse a change to a file whose bytes don't decode as UTF-8. They return `File is not valid UTF-8` and write nothing, so the file stays as it was.